**Migration sheet: moving vault management from raw HTTP to the Python, TypeScript or Go SDK**

A vault in Claude Managed Agents (beta) holds credentials that Anthropic manages for the developer. Teams that began with hand-written requests can replace each vault endpoint with one SDK method in the `beta` namespace. Python and TypeScript use identical names.

| HTTP request | Operation | Python / TypeScript | Go |
| --- | --- | --- | --- |
| `POST /v1/vaults` | CreateVault | `client.beta.vaults.create` | `client.Beta.Vaults.New` |
| `GET /v1/vaults` | ListVaults | `client.beta.vaults.list` | `client.Beta.Vaults.List` |
| `GET /v1/vaults/{vault_id}` | GetVault | `client.beta.vaults.retrieve` | `client.Beta.Vaults.Get` |
| `POST /v1/vaults/{vault_id}` | UpdateVault | `client.beta.vaults.update` | `client.Beta.Vaults.Update` |
| `DELETE /v1/vaults/{vault_id}` | DeleteVault | `client.beta.vaults.delete` | `client.Beta.Vaults.Delete` |
| `POST /v1/vaults/{vault_id}/archive` | ArchiveVault | `client.beta.vaults.archive` | `client.Beta.Vaults.Archive` |

Two names change between languages: `create` becomes `New` in Go, and `retrieve` becomes `Get`. Delete and archive remain separate calls in all three SDKs, so existing code that distinguishes them keeps that distinction after the move.

For the secrets inside a vault, Python and TypeScript repeat the same six method names under `client.beta.vaults.credentials`.

Header handling gets simpler after the migration. A raw request to a vault or credential endpoint has to carry an API key, an `anthropic-version` header and this beta header:

```
anthropic-beta: managed-agents-2026-04-01
```

The SDK attaches the beta header by itself on `client.beta.vaults.*` calls, so the line that set it manually can be removed. A shared helper should not force that header onto every request: memory store endpoints use `agent-memory-2026-07-22`, and a memory store request that carries both values returns a 400.